To mark an organization-owned Plugin as required from a shell, a Claude Enterprise administrator posts a JSON body with `installation_preference` set to `required`, passes an Admin API key with the `write:plugins` scope as a bearer token, and includes an `anthropic-version` header:

```bash
curl https://api.anthropic.com/v1/organizations/plugins/$PLUGIN_ID/installation_settings/$TARGET \
    -H 'Content-Type: application/json' \
    -H 'anthropic-version: 2026-10-21' \
    -H "Authorization: Bearer $ANTHROPIC_API_KEY" \
    -d '{"installation_preference": "required"}'
```

Setting `$TARGET` to `organization` covers the whole organization, and an ID prefixed `rbac_group_` covers one RBAC Group. The command calls the Claude Plugins API's Set Plugin Installation Setting endpoint.